An archived credential in a Claude Managed Agents (beta) vault keeps its key and loses its secret. The archive operation, `POST /v1/vaults/{id}/credentials/{cred_id}/archive`, purges the secret payload. The credential key, meaning the `mcp_server_url` or the `secret_name`, remains visible afterward. Because list calls exclude archived records by default, pass `include_archived=true` to see such a credential in a listing.